**So code-simplifier in the PR Review Toolkit plugin is meant for after review has passed?**

Yes. The best practices in the PR Review Toolkit README place the code-simplifier agent after code has passed review, where its job is to improve clarity and maintainability. The README notes that this agent preserves functionality while improving code structure. While a pull request is still under review, the advice is different: use whichever of the plugin's six agents fits a specific concern that has been raised, and once you have made fixes, do a targeted re-review.